The `description` field in the YAML frontmatter of `SKILL.md` is required for every Agent Skill, the packaged instructions that Claude discovers and uses. Its validation rules are brief: the value has a maximum of 1,024 characters, it must be non-empty, and it may not contain XML tags. Along with the Skill's `name`, this text is loaded into the system prompt at startup, before Claude reads the rest of `SKILL.md`.